While cleaning up an insurance-claims service written in Java, an engineer finds the string `files-api-2025-04-14` attached to every request that uploads a claim document for Claude. Nobody on the team recalls what it does, and they hesitate to remove it.

That string is the beta header that older code sent to use the Claude Files API, the feature for uploading a file and referring to it later by ID. A beta header is a value sent with a request to opt in to a feature still in beta. The Files API has since left beta, so this code should be moved off `files-api-2025-04-14`. With Anthropic Java SDK 2.56.0 or later, the engineer calls `client.files()` with no beta header:

```java
FileMetadata meta = client.files().upload(
    FileUploadParams.builder()
        .file(Paths.get("/path/to/doc.pdf"))
        .build());
```